On her first day at a consulting firm, Amara finds a URL in the welcome thread labeled "join our Claude workspace" and wonders whether she needs an account first. She doesn't. It is an invite link for a Claude Team or Enterprise organization, and the process handles sign-up.

She clicks the link her admin shared. If she isn't logged in, she is prompted to sign up or log in. Her email domain is then checked against the organization's allowed domains: a match lets her proceed, and a mismatch shows an error. Once the domain is verified, she is added automatically at the lowest available seat tier. Her request waits for an admin if the organization has reached its seat limit, and on some plans university email addresses may need approval. An existing member who clicks the link is redirected to the chat interface.